Three tools for producing references and three for checking them make up a set of six. Resolving, formatting and exporting are handled by `resolveIdentifier`, `formatCitation` and `exportCitation`. Retraction notices, open-access status and title-versus-record verification are handled by `checkRetraction`, `checkOpenAccess` and `verifyCitation`. These six are the tools of Scholar Sidekick MCP, the scholarly citation plugin listed in the Claude marketplace.